Customers of a travel-planning service sometimes get the same "your planner has a question" text twice. The backend sends one whenever Anthropic notifies it that a Claude Managed Agents session is waiting for input, and the logs show the same notification landing more than once.

Duplicates are normal for Managed Agents webhooks: an endpoint can receive one event several times. Every attempt carries the same top-level `event.id`, and that value equals the `webhook-id` header. Because the ID belongs to the event and stays fixed across deliveries, it is the right key for deduplication.

In a Flask handler using the Python SDK, check it before doing any work:

```python
event = client.beta.webhooks.unwrap(
    request.get_data(as_text=True),
    headers=dict(request.headers),
)
if event.id in seen_event_ids:
    return "", 204
seen_event_ids.add(event.id)
```

`seen_event_ids` is the application's own record of handled events. A repeat gets a `204` response and sends no second text.